**Q: One finding in my Claude Security scan is titled "Not shown: the report can still hold credential values". I was about to send the report to a teammate. I should hold off, shouldn't I?**

Yes, hold off. In the `claude-security --tui` view, that title means the step that removes credentials did not complete, so the report files can still contain credential values. The Claude Security plugin's instruction for this case is not to share the report files. Remove each password, key and token from them first. The command prints the paths of the report files when you quit the view.